Half the standard API cost was the offer Anthropic made on October 8, 2024, to developers whose Claude workloads could be processed asynchronously in large batches. A job that summarizes a large backlog of articles overnight fits that description. The offering started as a beta, dropped its beta header requirement on December 17, 2024, and received support for a delete endpoint on December 19, 2024. Its name is the Message Batches API.